In ppt-template-creator, a skill from Anthropic's anthropics/financial-services repository that builds reusable skills out of PowerPoint templates, the generated SKILL.md expresses body-text hierarchy through paragraph levels. Level 0 marks a section header and level 1 marks a bullet point. The slide content is held as a Python list of `(text, level)` tuples, one tuple per paragraph:

```python
content = [
    ("Section Header", 0),
    ("First bullet point", 1),
    ("Second bullet point", 1),
]
```